Keeping sensitive data and actions out of reach matters because on-screen content can act like instructions. A model operating a desktop with Claude's computer use tool, `claude-sonnet-5-6` for example, may under some circumstances obey a command found in an image or on a website although you told it otherwise, or may make errors because of it. Anthropic has trained the model to resist this, yet isolation is still advised. The name for this risk is prompt injection.